**Q: My `oncall-init` run got interrupted halfway. I assume I'm starting from scratch?**

No, the run picks up partway through. In the claude-tag-oncall plugin, `oncall-init` is the one-time setup skill run in a team's oncall / monitoring channel in Slack, and every one of its steps ends at a check that is verified against the real artifact. After an interruption, the skill resumes at the first step whose check does not pass. Earlier steps whose checks pass are not started over, so the resume point depends on what actually exists.